A team that already sends its Claude Platform Compliance API Activity Feed to a SIEM, or exports it for audits, can keep that setup when it begins receiving records of Anthropic staff viewing its content. The same feed and the same Compliance Access Key carry them. Teams with the Compliance API switched off first enable it and create a key. The records arrive as `anthropic_access` activities from Access Transparency.